**Taking the old server certificate out of service on Kubernetes**

With a certificate from the new certificate authority (CA) deployed to a Claude Enterprise MCP tunnel on Helm, the next goal is that no cluster serves the previous certificate. Installs made with `kubectl apply` or Kustomize follow the same Helm steps. Restart the deployment in every cluster, and move on only once the rollout has finished with all old pods gone. For an install named `mcp-tunnel`, the restart is:

```bash
kubectl -n mcp-tunnel rollout restart deployment/mcp-tunnel
```